Porting a self-hosted Claude Managed Agents worker from Python or Go to TypeScript adds items to the host's dependency list. Archive extraction, which Python and Go handle with their standard libraries, depends in the TypeScript SDK on `unzip` and `tar` being on `PATH`, and the runtime has to be Node.js 22+. The shell requirement does not change with the language. The SDK helpers skip any `PATH` lookup for it and need the exact path `/bin/bash`.